**Q: What are the FDA deadlines and requirements for a drug trial in Anthropic's clinical-trial-protocol skill? Mainly, how fast do safety reports go in?**

Safety reports are due in 15 days for unexpected related serious adverse events (SAEs) and in 7 days for fatal or life-threatening ones. Those figures come from the skill's Section 10.6 guidance (anthropics/healthcare repository) for Phase 2 or 3 drug studies under 21 CFR 312.

The guidance also lists submission of an investigational new drug application (IND) to the FDA, which has a 30-day review, and the study may proceed if there is no hold. It further lists institutional review board (IRB) approval, informed consent under 21 CFR 50, and annual reports covering safety, progress, amendments and investigator's brochure (IB) updates.